**Reaching Claude through Microsoft Foundry from Python**

The recycling-schedule chatbot of a mid-sized town is moving its Claude calls to Microsoft Foundry. Its maintainer once set up Amazon Bedrock with `pip install "anthropic[bedrock]"`, so he is holding up the pull request until he finds the matching bracketed word for Microsoft's platform.

He can merge without one. In the Anthropic Python SDK, Foundry support comes with the base `anthropic` package, which the chatbot already installs. The client class to import is `AnthropicFoundry`:

```bash
pip install anthropic
```

```python
from anthropic import AnthropicFoundry
```

Foundry is the exception among the SDK's six platform clients. The other five classes also live in the base package, but each relies on extra dependencies from one of four pip extras: `vertex`, `google_cloud`, `bedrock` or `aws`. Only `AnthropicFoundry` needs nothing more, so the chatbot's requirements list stays as it is.